A frontend developer at a bicycle shop is sketching the data model for a support tool. Agents put customers on hold, pick them back up, and leave half-written notes, and she is unsure what her code has to track for each conversation.

In the Contact Center architecture of the partner-built Zoom plugin for Claude (in Anthropic's knowledge-work-plugins repository), this belongs to the Engagement State Layer. It holds three things. One is the current `engagementId`, which identifies the engagement and serves as the primary state key. Another is the engagement status, which takes one of these values:

```
start
hold
resume
end
```

The third is engagement-scoped draft data, meaning drafts that belong to one particular engagement. In her tool, an agent's unfinished note is stored under that engagement's `engagementId`, and the hold-and-return moments correspond to `hold` and `resume`.